**Q: What happens if Claude Code refuses the call that resumes a Claude Security scan?**

The Claude Security plugin's continue-scan recipe tells Claude to follow none of the refusal's advice and to act on the reason. If the run is still running, Claude stops nothing and waits for its result. If the run has not exited yet, Claude tells you to type the command again in a minute. If the run's journal is not on disk, Claude says it cannot see the scan and only the session that ran it can continue it. If the user, the permission mode or the classifier did not allow the call, Claude removes nothing and says the scan can still be continued once that call is allowed. Any other reason leads to the "No way on" ending, where Claude explains why the scan cannot continue.